**The `external-idp` credential kind in Claude Desktop**

`inferenceCredentialKind: "external-idp"` is the **Identity provider sign-in (OIDC)** credential kind in Claude Desktop. Used with `inferenceIdpOidc` and `inferenceIdpAuthFlow`, it is an equivalent way to write LLM gateway single sign-on, matching `interactive` plus `inferenceGatewayOidc`. Amazon Bedrock identity provider sign-in relies on these same keys. The `interactive` form keeps working, so stay on it until every device runs Claude Desktop 2.7032.0 or later.